An approval service written in Go at a car-sharing company has two planned branches: one for Slack channels that have never been configured for Claude, and one for channels that already have instructions and a model. The developer fears that treating both alike would wipe the second group's configuration.

One path covers both. With the Claude Tag API, which is in beta and available only to Claude Enterprise organizations, Claude is turned on in an approved channel by setting up the channel with `enabled` set to `true`. The field is spelled `Enabled` in Go and C#. A channel that's already set up keeps its other settings, so existing instructions survive.

The service authenticates with an Enterprise Admin API key. Right after setup, it should attach each Bundle, a named set of access, that the channel needs, so that Claude's first session there has its tools.